A program lead at a biotech company has watched two AI trials succeed in small teams. Leadership now asks her what it would take to get the whole company working this way.

Step 3 of Anthropic's Enterprise AI Transformation Guide for Life Sciences, titled "Scale impact," addresses this move from successful pilots to organization-wide adoption. It names three requirements. The first is structured training that builds real capability. The second is centers of excellence, meaning specialized teams that sustain and expand AI capability, and these should include scientific domain experts. The third is governance that scales with adoption while protecting patient safety and compliance.

Her answer to leadership can therefore have three parts: how staff will be trained, which team will support and extend the work, and how oversight will grow as more people use AI.